# Troubleshooting: "Environments are managed by your organization" in Claude Code

**Symptom.** While working with Claude Code cloud sessions, you see one of these messages:

- "Environments are managed by your organization"
- "Your organization doesn't allow sessions in this environment"

**Possible cause.** An Owner may have turned off personal environments. On Team and Enterprise plans, someone with an Owner role can do this so that the limits set on the organization's shared environments, such as reachable domains, govern what members can do in cloud sessions. The setting affects any Anthropic-hosted environment that belongs to one person, and your own **Default** environment is one of those.

**What stops working.** New cloud sessions can't start in a personal environment, and neither can cloud scheduled task runs or project threads. The rule covers Owners' personal environments as well as other members'.

**Fix.** Choose a shared environment or a self-hosted environment everywhere you used a personal one:

- for new sessions
- for scheduled tasks
- for projects

In the terminal, change the default environment for cloud sessions that you create from the CLI:

```
/remote-env
```

The command opens a picker of existing environments and saves your choice. It doesn't start a session.

**If a session is still running in your personal environment.** Push your work right away. The session may carry on until it becomes idle, but from that point it can neither run commands nor reach its files.

**Are my environments gone?** No. Your personal environments remain saved, and you can find them in **Settings > Code**.